**I'm new to this space and curious about the people at the top. What is it about Crunched that appealed to senior dealmakers?**

Anthropic's case study on Crunched, an AI Excel analyst built on Claude, points to the ability to economically pursue inherently valuable analyses earlier and more comprehensively. It said that this ability resonated with senior dealmakers across finance and consulting. The case study describes these people as constantly spotting analyses that would be valuable yet remain too expensive given time and capacity limits, since the transaction size often doesn't justify putting more associates on a deal. With Claude Opus 4.5, it said, Crunched enables that previously cost-prohibitive work, so the analyses can be done sooner in a deal and in greater breadth.